Hana, a data analyst, tried to add Claude Code to her Linux workstation with npm and hit a permission error. Her habit with such errors is to rerun the command as root, and she is about to do the same here.

She should not. Claude Code must never be installed with `sudo npm install -g`, because doing so can lead to permission issues and security risks. Updates are a second reason: Claude Code runs npm without `sudo` when it updates itself, so an install that needs `sudo` can't update automatically.

The fix is to resolve the permission error with the troubleshooting guidance for permission errors in the Claude Code docs, then install as her normal user:

```bash
npm install -g @anthropic-ai/claude-code@latest
```

This command requires Node.js 18 or later. If `npm --version` starts with `12`, the "Fix an npm 12 install" procedure applies instead.